**Same fields, different state, different verdict**

A $1500 sign-up bonus is flagged in California and blocked in New Jersey in a synthetic demo from the Claude Cookbook content moderation guide. One rule flags bonuses over $1000 everywhere, and a second, scoped to state eq "NJ", blocks them. An unreadable amount, passed as None, leads to review. No model takes part: both rules are written by hand in a Python list named `demo_rules` and passed to the engine's `evaluate` function.

```python
fields = {"bonus_amount_usd": 1500}
evaluate(demo_rules, fields, {"state": "CA"})                      # FLAG
evaluate(demo_rules, fields, {"state": "NJ"})                      # BLOCK
evaluate(demo_rules, {"bonus_amount_usd": None}, {"state": "NJ"})  # NEEDS_REVIEW
```